**Q: I installed a plugin in Claude Code and it doesn't seem to be doing anything. The marketplace validated fine earlier. Where can I see whether it actually loaded?**

Run this command:

```bash
claude plugin list
```

If the plugin failed to load, Claude Code shows it in the output along with the error, which gives you the actual reason to investigate.

The earlier clean validation doesn't contradict a failure now. `claude plugin validate <path>` catches problems such as a malformed entry in `marketplace.json`, but errors can still surface at install or load time after it passes, for example when the plugin's `source` can't be fetched. Use `claude plugin list` to see load failures that validation missed.